To give Claude a browser task from the terminal, begin a Claude Code session that has Chrome connected. On the very first such launch, an introductory dialog covers the Claude in Chrome integration and its site permissions; it appears once, and Enter moves past it. Provided you have the extension (version 1.0.36 or later), a direct Anthropic plan, and a `/login` sign-in, the shell command adds the `--chrome` flag:

```bash
claude --chrome
```